**Q: I'm new to this plugin. What do I have to tell Claude before it can run `/competitive-brief`? Do I need to write up my own company first?**

Only one input is required: the name of at least one competitor to analyze. The competitive-brief skill in Anthropic's Marketing plugin (knowledge-work-plugins repository) treats information about your own company or product as optional but recommended. That context has three parts: what you sell and to whom, your positioning or value proposition, and the key differentiators you want to highlight. Supplying it has a visible effect on the brief, because the skill includes your company in its messaging comparison matrix only if you provided your positioning context.